Two symptoms in Claude Managed Agents share a possible cause. In the first, a new session is unable to reference a particular agent, environment or memory store, even though earlier sessions carry on. In the second, a session keeps working but what it writes never lands in its memory store. Both follow when the resource has been archived: that state shuts out new sessions, lets existing ones continue, and keeps their writes from an archived memory store.